# Questions and answers: files and nested skills over MCP

These answers describe the MCP Skills Extension (SEP-2640, created 2026-04-23, Final status), which exposes the files of an Agent Skills directory as Model Context Protocol resources. A skill entry, as returned by `skills/list`, has a `resources` field that can enumerate those files.

**Can a host download a whole skill as one archive?**
No. The extension defines no packed or bundled retrieval form. The entry's `uri` is the complete resource URI of `SKILL.md` and is read with `resources/read`. Each supporting file, such as `skill://pdf-processing/scripts/extract.py`, is a sibling resource under the same skill path and is addressed individually.

**Which files does a `resources` array have to list?**
All of them, once each. That includes `SKILL.md`, whose item matches the top-level `uri` and supplies its digest and size. Nothing outside the skill's directory may be listed.

**What about a skill nested inside another skill?**
From the enclosing skill's point of view, the nested skill's files are supporting files, so the enclosing array lists them too. Suppose a skill at `skill://pdf-processing/forms/SKILL.md` sits inside `pdf-processing`. That file can appear in the `resources` of both entries.

**Does editing the nested skill affect the outer one?**
Yes. Because the outer array includes those files, a change to the nested skill is also a change to the enclosing skill's set of resources.

**Can a nested skill reuse a top-level skill's name?**
It can. Names in a listing SHOULD be unique but are not guaranteed to be, and the same overlap occurs with `acme/billing/refunds` and `acme/support/refunds`, which are both named `refunds`. Hosts MUST NOT treat names as unique.